"How long until we can try it?" a product owner asked her engineers about a proposed AI feature, and she wanted an outside example of a quick timeline. N26's experience with Claude, told in Anthropic's customer story, gives one. Carolina Tavares, Lead Product Manager at the digital bank, said: "Deployment was rapid." For some opportunities, the N26 team went from initial implementation to testing after only 1-2 weeks. The story credits that pace to Claude's performance and straightforward integration. The product owner kept the qualifiers in mind when passing it on: the 1-2 week figure applied to some opportunities, not to every project, and it measured the time to reach testing or initial evaluation.